**Q: How do incoming HTTP requests reach my MCP class on a Cloudflare Worker, and what happens if someone hits the root URL?**

Routing lives in the Worker's default export. In the Cloudflare Workers scaffold from the `build-mcp-server` skill in Anthropic's mcp-server-dev plugin, that export has a `fetch(request, env, ctx)` handler that checks the path. Requests for `/mcp` are passed to `MyMCP.serve("/mcp").fetch(request, env, ctx)`, where `MyMCP` is your class extending Cloudflare's `McpAgent` wrapper. Every other path, the root included, gets a 404 response with the body "Not found".

```typescript
export default {
  fetch(request: Request, env: Env, ctx: ExecutionContext) {
    const url = new URL(request.url);
    if (url.pathname === "/mcp") {
      return MyMCP.serve("/mcp").fetch(request, env, ctx);
    }
    return new Response("Not found", { status: 404 });
  },
};
```